**Pacing tool use within a token limit**

Release 0.2.84 of the Claude Agent SDK for TypeScript brought two additions about how much work a model does. Effort values became directly referenceable through the exported `EffortLevel` type, which then listed these four:

```ts
'low' | 'medium' | 'high' | 'max'
```

Separately, a token limit could be made known on the API side so that the model could spread its tool use to fit inside it. That option is `taskBudget`.